**No JSON payload is sent to archive an agent**

To archive a Managed Agents agent from a shell, a developer needs the agent's ID in `$AGENT_ID` and an API key in `$ANTHROPIC_API_KEY`. The request has no payload, so the command sets the method with `-X POST` and states a content length of zero:

```bash
curl https://api.anthropic.com/v1/agents/$AGENT_ID/archive -X POST \
    -H "Authorization: Bearer $ANTHROPIC_API_KEY" \
    -H 'anthropic-beta: managed-agents-2026-04-01' \
    -H 'anthropic-version: 2026-10-21' \
    -H 'Content-Length: 0'
```

This command calls the Claude API's beta Archive Agent endpoint on `api.anthropic.com`.